**`claude-sonnet-5-6` for bulk traffic**

`claude-sonnet-5-6` is the suggested Claude API model when production volume is high. Its rates are $2.00 per 1M input tokens and $10.00 per 1M output tokens, half of the $4.00 and $20.00 charged for `claude-opus-5-6`, which remains the default for most other tasks. Selecting it in the Python SDK is a matter of the `model` argument:

```python
standard_response = client.messages.create(
    model="claude-sonnet-5-6",
    max_tokens=16000,
    messages=[{"role": "user", "content": "Summarize this document"}]
)
```